**I've got a dark banner on a slide and need the lettering in white. My understanding is that the color goes inside the run's properties. Is that right?**

Yes. In the PowerPoint XML Reference of the pitch-deck skill, part of the Pitch Agent plugin in anthropics/financial-services, white text for a dark or colored background comes from a solid fill nested in `<a:rPr>`, the properties element of a text run:

```xml
<a:r>
  <a:rPr lang="en-US" sz="1000" b="1" i="1" dirty="0">
    <a:solidFill>
      <a:srgbClr val="FFFFFF"/>
    </a:solidFill>
  </a:rPr>
  <a:t>White text on colored background</a:t>
</a:r>
```

The value `FFFFFF` on `<a:srgbClr>` is white. That example run also carries the attributes `sz="1000" b="1" i="1"`.